Last month, agronomists at a seed cooperative could ask Claude about field trial results without trouble. After a repair, their administrator spots a certificate entry that wasn't there before and asks the developer what it means.

The link is a Claude Enterprise MCP tunnel, and the repair ran its setup again. When an install used to work and an Owner (Owner or Primary Owner) finds that setup added a new certificate authority (CA) under **Certificates**, the CA stored by that install was lost. The remedy is to switch the install to the new CA. The procedure needs OpenSSL 3, and it runs in the cluster on Helm or on the first host on Docker Compose.

Owners reach the tunnel's page from **Organization settings > Tunnels** in claude.ai. A research preview tunnel can use this procedure only on release 3.0.0 or later.